Wonder, a design plugin in the Claude marketplace, is built on real HTML and CSS. Its listing draws a consequence from that foundation: when Claude works on the Wonder canvas, it handles the actual structure and styling of a design instead of screenshots of it. The listing gives the HTML and CSS base as the reason Claude can work this way.